A piano teacher's inbox is full of weekdays and times. One parent writes to propose a lesson slot, and another mentions that her son finished his practice book on Thursday. The teacher wants a reply about her calendar drafted only for the first.

The inbox-manager skill in Anthropic's Small Business plugin distinguishes a scheduling thread from a mere mention of a date. Its own pair of examples marks the line: "Can we do Thursday at 2" is scheduling, while "We finished Thursday" is not.

The distinction determines how Claude treats the email. For a scheduling thread, inbox-manager drafts the reply itself, names any calendar conflict, and never books, accepts, or declines anything. A date mentioned in passing does not make an email a scheduling thread, so the note about the practice book is not treated as one.